Messages API support for classifier refusals on the Claude API has the status Available. These refusals are responses that a safety classifier declined, with `stop_reason` set to `refusal`. By family, the models are:

- Fable: Claude Fable 5.2, Claude Fable 5.1, Claude Fable 5
- Mythos: Claude Mythos 5.2, Claude Mythos 5.1, Claude Mythos 5
- Opus: Claude Opus 5.6, Claude Opus 5.5, Claude Opus 5
- Sonnet: Claude Sonnet 5.6, Claude Sonnet 5.5
- Haiku: Claude Haiku 5.5

Other platforms, such as Amazon Bedrock, have their own model lists.